**Where is the summarize command in the research-agent demo defined, and what does it do?**

In Anthropic's GitHub repository anthropics/claude-agent-sdk-demos, the research-agent demo defines its `/summarize` slash command in the file `research-agent/.claude/commands/summarize.md`. The file opens with a short block of frontmatter (metadata at the top of a Markdown file) that holds the command's description:

```
---
description: Summarize all current research findings
---
```

The body of the file is the instruction Claude follows. Its first line tells Claude to read all research notes in `files/research_notes/` and create an executive summary. That directory is where the demo's Researcher subagents save their findings after searching the web, so the command works from material the system has already gathered.